A car repair assistant keeps a thick service manual at the start of every conversation and reuses it from the cache. To save money, the developer changes the request's reasoning settings each turn: light for small talk, heavy for diagnosis. Cache hits fall.

On the Claude API, `thinking.type` and the top-level effort are both part of the prompt that gets cached. Changing either one can make cached content stop matching. The rule is to pick both values at the start and keep them the same for the whole conversation.

The developer can still vary effort between small talk and diagnosis. Per-message effort changes effort partway through a conversation and keeps the cache. The assistant fixes `thinking.type` and the top-level effort, then uses per-message effort when a hard diagnostic question comes in.